**Reading an HTTP 400 response when retrieving a Claude API environment**

An HTTP 400 status alone does not separate the two specific errors that can come back when a client retrieves an environment, since both share that status. The response body tells them apart: the field `error.details.error_code` holds either `organization_on_hold` or `claude_code_key_creator_not_member`. Those are the two codes listed for the Claude API's beta Get Environment endpoint, `GET /v1/environments/{environment_id}`. General HTTP errors, which every method may return, remain possible in addition to them.